**I was about to `kubectl exec` into the dispatcher pod to run `cma-dispatcher preflight`. That's where it belongs, right?**

Run it from your own machine with your kubeconfig, not inside the pod. `preflight` checks a Claude Managed Agents sandbox install on Kubernetes, and it reads kinds that the dispatcher's Role does not grant: templates, RuntimeClasses, StorageClasses, the namespace and the Deployment.

It needs the same three variables that the environment Secret holds. The base URL must be one that your machine can reach. On an `eks` or `generic` cluster the command is:

```sh
ANTHROPIC_ENVIRONMENT_KEY="$KEY" ANTHROPIC_ENVIRONMENT_ID="$ENV_ID" ANTHROPIC_BASE_URL="$BASE_URL" \
  cma-dispatcher preflight -namespace cma -skip-network-probe
```

On GKE, add `-claim-mode direct -api-version auto`.